**Timeline: Coinbase's adoption of Claude, stage by stage**

Anthropic's case study on the cryptocurrency exchange Coinbase gives no calendar dates or Claude model version, but it describes several stages of adoption.

**Selection.** Performance, multi-cloud flexibility, and security features led Coinbase to Claude. Varsha Mahadevan, Senior Engineering Manager at Coinbase, said Claude beat all competitors in Coinbase's internal tests, and that "Its performance and availability in AWS Bedrock and Google Cloud were key in our decision."

**Preparation before release.** Ahead of releasing its conversational AI system, Coinbase held several collaborative sessions with the Anthropic team. Coinbase walked Anthropic through its system architecture and shared the prompts used in its AI chain. Anthropic responded with feedback, best practices, and tips for optimizing Claude prompts, which Coinbase worked into its implementation. Anthropic also showed examples of its own complex internal prompts, and these inspired Coinbase to structure its instructions to Claude more effectively.

**Results in customer support.** The case study reports a higher automation rate for the customer-facing chatbot, shorter customer service handling time, and significant gains in search relevance for the AI-powered help center. It also reports capacity for thousands of messages per hour and support for several million users.

**Internal building, at an unstated point.** Coinbase also created CB-GPT (Coinbase GPT), an internal platform on which teams quickly prototype and launch new AI use cases. Mahadevan reported, "We've built over 35 to 50 applications."

**Plans at the time of the case study.** Coinbase intended to expand personalized support enriched with customer data, apply AI across more business functions, and develop custom fine-tuned models for specialized tasks. It also planned to explore AI applications in crypto trading, security, and product development.